**Trimming the cloudflared command breaks a manual MCP tunnel**

Imagine tidying `docker-compose.yaml` and shortening the cloudflared command to `tunnel --no-autoupdate run`. On an MCP tunnel installed without programmatic access on Claude Platform (research preview), all requests then come back as 503 responses. cloudflared, the container that passes traffic to the proxy, is left with nowhere to send them, since the manual flow pushes no ingress rules. The forwarding target returns when the command becomes `tunnel --no-autoupdate run --url http://localhost:8080` again, with the `--url` flag restored.